**Reply to a forum post: "I turned thinking off and Claude Sonnet 5.6 still gives me a 400"**

You wrote that your invoicing assistant sends `tool_choice` as `{"type": "any"}` to Claude Sonnet 5.6 on the Messages API, and that you have tried every thinking configuration. You can stop trying, because thinking isn't the cause here.

What you are using is called forced tool use. It obliges Claude to call a tool even when a direct answer is possible, and it has two types: with `any` Claude chooses among your tools, and with `tool` you name the one to call. Eight models answer both types with a 400 error whatever the thinking settings are:

- Claude Sonnet 5.6 and Claude Sonnet 5.5
- Claude Opus 5.6 and Claude Opus 5.5
- Claude Fable 5.2 and Claude Fable 5.1
- Claude Mythos 5.2 and Claude Mythos 5.1

The thinking rule you may have had in mind concerns the other models, such as Claude Opus 5, which do accept forcing. On those, adaptive thinking is compatible with `any` and `tool`, while manual extended thinking (`thinking: {type: "enabled"}`) produces an error with either.

You also asked whether `strict: true` on your tool definitions would help. Strict tool use together with `any` guarantees two things at once: a tool call happens, and its inputs match your schema. That pairing depends on `any` being accepted, so it is unavailable on Claude Sonnet 5.6 and the rest of the list.

To stay on Claude Sonnet 5.6, switch to an alternative to forced tool use. Leave `tool_choice` at `auto`, which works on every model, and ask for the tool by name in a `user` message, for example "Use the create_invoice tool in your response." Claude Sonnet 5.6 might still reply without calling it, so have your code look for a `tool_use` block.